**`workflow.run_id`**

`workflow.run_id` is an attribute on Claude Code's OpenTelemetry events that identifies a Workflow tool run. Its value is prefixed `wf_` and matches the run identifier reported in the Workflow tool result. It appears on the API and tool events emitted by agents that belong to that run. Filtering events by one `workflow.run_id` reconstructs the run's API requests and tool results. The attribute is never attached to metrics.